**Q: Could someone show a working Claude Opus 5.6 call in Python? My Claude Opus 5 version pinned the tool by name with `tool_choice={"type": "tool", "name": "get_weather"}`.**

Claude Opus 5.6 rejects that type with a 400 error. Change the model, turn on strict tool use, switch to `auto`, and name the tool in the message:

```python
client.messages.create(
    model="claude-opus-5-6",
    max_tokens=1024,
    tools=[{**tool, "strict": True} for tool in tools],
    tool_choice={"type": "auto"},
    messages=[
        {
            "role": "user",
            "content": "What is the weather in Paris? Use the get_weather tool.",
        }
    ],
)
```

Be careful with the list comprehension, since it marks every tool strict. In real code, set `strict` only on custom tools whose `input_schema` fits the JSON Schema limitations. The model might still skip the tool, so handle a response with no `tool_use` block.